"Do we need to provision anything, or request another credential?" asks an engineer at a solar-panel monitoring company. His team wants tamper evidence for the access events that Anthropic reports, and he has set aside a sprint for setup.

Little setup is needed on Claude Platform. The transparency log, an append-only signed record that is currently in beta, is part of Access Transparency, which is available to eligible customers. Once Access Transparency is enabled, Anthropic maintains one log for the organization. The engineer reads it through the Compliance API with the same key and scope used for the Activity Feed: a Compliance Access Key with the `read:compliance_activities` scope. If the team already has that key for the feed, it works for the log too.

The log is created when the first Access Transparency event is recorded after enablement, and its endpoints return `404` until then.